**Q: How does Claude Tag decide which environment a Slack channel's sessions run on? One of our channels started on an environment I wasn't expecting.**

A channel's sessions run on the environment or runner pool that is set on the nearest scope or by a matching channel rule. When none is set, they run on the organization's default environment. For a surprising result, then, look at what the nearest scope has pinned and at whether a channel rule matches the channel. If a rule sets the environment, the line under **Environment** on the channel's page names that rule, though Slack Connect channels and channels with channel-only access don't use it. If nothing is set at all, you are seeing the organization default.